**Q: I tend to throw out lots of ideas mid-build. What happens to the ones that launch-your-agent decides are too big for the first version?**

They get written down right away. Whenever something doesn't belong in v0, the first version of your Claude Managed Agents agent, Anthropic's launch-your-agent skill tells Claude to add it to NEXT-DIRECTIONS.md in the moment. Each entry records what the item is, why it was deferred and how to do it.

Entries are slotted into numbered versions (v1, v2 and so on), so the file reads as planned releases. In the words of the repository's CLAUDE.md, "not yet" always comes with "here's exactly how, in v1". Deferrals also carry a tag: not-possible, needs-credential or out-of-scope.